A landscape designer named Tobias has finished testing a skill that drafts planting schedules. He now wants a single file he can install.

The skill-creator skill from Anthropic's anthropics/claude-plugins-official repository has a step called "Package and Present" for this. It first tells Claude to check whether the `present_files` tool is available. If it is not, Claude skips the step. If it is, Claude packages the skill folder into a `.skill` file with this command, replacing the placeholder with the folder's path:

```bash
python -m scripts.package_skill <path/to/skill-folder>
```

Claude presents the `.skill` file to Tobias and, after packaging, directs him to the resulting file path so that he can install it.